Creating a new Secret with a replacement connect token does not by itself move a Helm install of a Claude Enterprise MCP tunnel onto that token. The install reads from whichever Secret its values name. Note the existing name, enter the new one, and apply the change; the rollout is finished once all old pods are gone and every new pod is Ready (connected to Anthropic). The setting you edit in `values.yaml` is `tunnel.connectTokenSecret`.